# How an application built on the Zoom Video SDK UI Toolkit is structured

The Zoom Video SDK UI Toolkit gives a web application video conferencing through ready-made UI components, so developers do not have to construct the interface themselves. The partner-built Zoom plugin for Claude, in the anthropics/knowledge-work-plugins repository on GitHub, presents it as complete, production-ready and usable across frameworks. The architecture that the plugin lays out has a frontend half and a backend half.

In the frontend, the toolkit contributes five pre-built components: a video grid/gallery, a control bar, a chat panel, a participants list and a settings panel. These components rest on the Zoom Video SDK, the underlying engine, which takes care of WebRTC, media processing and session management. Application code starts a session by handing the toolkit a container element and a configuration object, and it can register callbacks for the moments when the session is joined and closed. In the plugin's React example, the container is held by a ref named `containerRef`:

```typescript
uitoolkit.joinSession(containerRef.current, config);

uitoolkit.onSessionJoined(() => console.log('Joined'));
uitoolkit.onSessionClosed(() => console.log('Closed'));
```

The call to `joinSession` joins the session and renders the interface into the container.

A backend is required as well, and it can be written in Node.js, Python or any other language. Its job is to offer an endpoint that generates session tokens in the form of a JWT, a signed token that the frontend passes to the toolkit. That endpoint uses the Video SDK Secret. The plugin warns that this secret must never be exposed, which is why token generation happens on the server and not in the frontend.